Worker threads in a drone-mapping startup's test agent accept whatever input arrives, so a missing package name would surface only after a thread has been launched. Anthropic's Python async tool loop example for the Claude Messages API checks first. Its `start_tests` function handles a call to the slow `run_tests` tool and returns a `tool_result` immediately:

```python
package = tool_input.get("package")
if not isinstance(package, str):
    return {
        "type": "tool_result",
        "tool_use_id": tool_use_id,
        "content": "Missing input: package",
        "status": "failed",
    }
packages[tool_use_id] = package
running[tool_use_id] = executor.submit(run_tests, package)
return {
    "type": "tool_result",
    "tool_use_id": tool_use_id,
    "content": f"Started the tests of {package}. They are still running.",
    "status": "running",
}
```

If `package` isn't a string, nothing starts and the result is `"failed"`. Otherwise the name is recorded, the work goes to `executor`, a `ThreadPoolExecutor`, and Claude gets a `"running"` result, meaning that the final result comes later.